**`notifications/tools/list_changed` and cached results**

`notifications/tools/list_changed` is the message a Model Context Protocol (MCP) server pushes when the result of `tools/list` changes. Under SEP-2549 (created 2026-04-09, Final), a relevant notification like this one, received while a TTL is active, invalidates the cached response. The TTL is the `ttlMs` value, a freshness period in milliseconds. The client SHOULD re-fetch regardless of how much of that period remains. Since the SEP is a record of the design at finalization, the current MCP specification is the place for authoritative requirements.